After an afternoon of repairing a reserve workbook with Claude for Excel, Kwame starts typing up notes on what he changed and why reserves moved. He assumes that he must explain it all again before Claude can help with the filing memo.

He can skip the notes. A Claude for Excel conversation carries over into Claude for Word, provided both add-ins are installed. When Kwame signs off on the workbook and opens the filing memo in Claude for Word, it already knows which formulas he fixed and which movements need narrative. He doesn't re-explain the reserve walk, the comparison of this quarter's reserves with the prior quarter's. One request is enough:

```
draft the reserve adequacy section and the methodology disclosure
```

The earlier step differs: Claude for Excel begins its own conversation, so a review run elsewhere reaches it as a pasted brief.